# Decision guide: when `modernize-transform` stops, asks or proceeds

The `modernize-transform` command in the Code Modernization plugin (Anthropic's claude-plugins-official repository) tells Claude how to respond to several conditions before code is written.

**Is the code at `legacy/$system`?** If it is, Claude reports where the path points using `readlink legacy/$system`, because it is often a symlink. If it is not, Claude stops, and the fix is `/code-modernization:modernize $system --source <path to the code>`.

**Does `MODERNIZATION_BRIEF.md` exist?** If so, it is binding. Claude finds the phase whose `Command:` is this one and whose `Modules:` include the module, then follows its scope, entry criteria, exit criteria and any user edits.
- When an entry criterion is unmet, meeting it is the next step, and re-planning around it is not allowed.
- When no phase covers the module, Claude stops and asks which phase this is.

**Have the module's rules been reviewed?** Claude reads the rules in `BUSINESS_RULES.md` that reference the module and any verdicts in `analysis/$system/RULE_REVIEWS.json`.
- A rule marked `wrong` is not pinned as the oracle, the reference for correct behavior. Claude uses the reviewer's note for what is right and asks if the note does not say.
- A P0 rule marked `discuss` is a question to settle at the plan gate before any code.

**Has the user approved the plan?** Until the approval is explicit, Claude writes no code, using plan mode where available. The plan must set out the in-scope source files, the target structure, the rules and behaviors covered, the method of proving equivalence, and anything ambiguous that needs a human decision now.